Getting from an idea written in a GitHub issue to an app on CloudFront starts with a reaction on the issue. `issue-poller.yml` spots approved issues, then `agent-builder.yml` takes a lock and invokes AWS Bedrock AgentCore. Next, `bedrock_entrypoint.py` clones the repo and resolves configuration, and `claude_code.py` wraps the Claude SDK to run the agent session. Claude builds the application and commits to the `agent-runtime` branch, after which `deploy-preview.yml` builds and deploys it to CloudFront. This is the pipeline of the archived riv2025-long-horizon-coding-agent-demo repository from AWS re:Invent 2025.